# Worked example: triaging a week of MCP tunnel client logs

An operator runs several Claude Enterprise MCP tunnel installs and collects the distinct messages that their tunnel clients logged over a week. Each message gets sorted into "leave it" or "act".

```text
relay disconnected, reconnecting
authentication service unavailable
exceeds limit 100
is below minimum supported version
certificate signed by unknown authority
```

**Line 1.** The word `relay` is the log's name for Anthropic's tunnel endpoints. Anthropic can drop a connection at any time, including during its own deployments, and the client reconnects by itself while new requests use another open connection. The operator tests the three escalation conditions: a rising `attempt` value, all connections down for more than 1 minute, and a pod losing Ready status. None occurred, so the line needs no work.

**Line 2.** This message is handled the same way as `HTTP 503 Service Unavailable`. The client retries, so the operator waits and leaves the token alone, since a fresh one wouldn't help.

**Line 3.** One tunnel has gone over the route limit. The operator moves some routes to another tunnel. Deleting routes or asking the Anthropic account team about the limit were the alternatives.

**Line 4.** The fix depends on the tunnel. This one isn't from the research preview, so the operator upgrades to the latest release. A research preview tunnel on a release before 3.0.0 would follow the upgrade from research preview instead.

**Line 5.** The affected install sits behind a forward proxy. The operator opens the forward proxy instructions at **Choose what the forward proxy inspects**. Because the message came from the tunnel client's log, the case to use at **Continue the deployment** is the one for a running stack.